A quantitative developer exports a revenue figure from Python and opens the image. The lines look grainy, the title is clipped at the top edge, and a wide empty border surrounds the plot.

All three faults appear in the troubleshooting guide for Task 4 (Chart Generation) of the initiating-coverage skill, in Anthropic's anthropics/financial-services repository. A pixelated chart has low resolution, and the fix is to ensure `dpi=300` in `plt.savefig()`. Labels or titles cut off at the edges are fixed with `bbox_inches='tight'` in the same call. Too much white space is removed by calling `plt.tight_layout()` before saving.

```python
plt.tight_layout()
plt.savefig('chart_02_revenue_growth_trajectory.png', dpi=300, bbox_inches='tight')
```

Order matters for the white-space fix, since the layout call has to come before the save. The `dpi=300` setting also meets the skill's 300 DPI minimum for chart files.